Jotform App Builder is a connector listed in the Claude marketplace at claude.com/marketplace/plugins/jotform-apps. It is meant for building and managing no-code apps with AI, meaning apps that are made without writing program code. The work happens directly in Claude: once the connector is added, a user creates and customizes apps from within the chat. The listing describes the apps it produces as fully functional.